**Briefing for Team and Enterprise administrators: Gmail attachments in Claude**

*What the capability is.* Claude's Gmail connector, which links Claude to a user's Gmail, lets Claude download a file that arrived as an email attachment. PDFs and Office files are examples. Once the file is downloaded, Claude can read it or work with it.

*What an Owner must do.* On Team and Enterprise plans, the connector has to be enabled first, and the role that enables it is an Owner or Primary Owner. Until one of them has done so, members on those plans cannot have Claude download and work with their Gmail attachments.

*What each member does afterward.* A member goes to the Connectors page in Claude, connects Gmail, and asks Claude about an attachment. When the member uses chat, code execution and file creation need to be on.

*When attachments stay unavailable.* An organization's setting for reading email affects this feature. If the organization sets reading email to need approval, opening attachments isn't available. The same holds if the organization blocks reading email. Apart from those two settings, opening attachments isn't available in every organization.

*Questions to check when a member reports a problem.* Has an Owner or Primary Owner enabled the Gmail connector? Has the member connected Gmail on the Connectors page? In chat, are code execution and file creation on? Is reading email set to need approval, or blocked? Even when all four answers are favorable, the organization may be one where opening attachments isn't available.